Marisol advises students at a community college career center. A student asked her whether AI is showing up in the kind of work he wants to do, and she wanted something firmer than headlines to go on. She is not a researcher and has no special access to labor data.

The Anthropic Economic Index connector for Claude is meant for people in her position. Anthropic released it so that anyone can ask Claude how AI is being used across occupations, tasks, and places. The connector links a Claude chat to the Anthropic Economic Index, which measures how AI is actually being used in the economy.

To use it, Marisol finds the connector in claude.ai and then types her question to Claude in ordinary language, asking about the occupation her student has in mind.